**`@mcp.prompt` in a Python MCP server**

The `@mcp.prompt` decorator defines a prompt, a pre-written instruction template, in a Python Model Context Protocol (MCP) server. It takes a `name` and a `description` and sits directly above the function that builds the prompt. The pattern is similar to the decorator pattern used for tools and resources.

```python
@mcp.prompt(
    name="format",
    description="Rewrites the contents of the document in Markdown format."
)
def format_document(
    doc_id: str = Field(description="Id of the document to format")
) -> list[base.Message]:
    # Return a list of messages
```